After the first person is given setup rights for a Slack channel in Claude Tag, a new custom role exists in the Enterprise organization. Its name begins with **Channel managers** and continues with the name and ID of the channel. Members benefit from it only while their access level is **Custom roles**. The role is how channel managers, non-Owners who set up Claude in specific channels, are implemented, and the permission it holds is **Claude Tag channel setup**.